Each department adopting Claude Cowork, Anthropic's product for delegating multi-step work to Claude, benefits from colleagues who can support their peers from day one. To find them, an organization looks for staff who signed up for the pilot on their own or who already try out AI tools. Two to three such people are chosen for every department or team as part of the pilot group. These enthusiastic adopters, who spread usage among their peers, are called champions.